**Quick one: what kind of request do the retention terms for Claude's web-browsing toolset attach to?**

They attach to `/v1/messages` with the `browser` toolset. In practice that is a Messages API request that declares the browser use tool by adding an entry of type `browser_toolset_20260801`, with no `name`, to its `tools` array. The tool lets Claude read and interact with webpages in a browser that your application operates.

Two terms hold for that endpoint. First, it is eligible for zero data retention (ZDR), subject to the restrictions that apply to Covered Models. Second, it is not covered under HIPAA readiness, although requests that include the tool are not blocked.